**Q: When does an MCP server for Claude actually need OAuth instead of a simple API key?**

Choose OAuth, the standard in which each person signs in with their own account, if any tool has to do one of these things:

- Record who did something.
- Show a person's own data.
- Be limited to some members of an organization.

One such tool is enough. Compare two internal servers. A staff handbook search isn't safe for the public, but it doesn't need to know who is searching, so an API key does the job with less setup. A server that books meeting rooms for staff must know whose name each booking is in, so it needs OAuth.